Legal teams differ on whether an NDA's destruction/return clause must exempt standard backup and archival retention systems: some insist on the exception and push to have it added, and others accept the agreement without it. That observation comes from Anthropic's commercial-legal plugin in the claude-for-legal repository, which has Claude follow the team's recorded playbook position on the matter and ask the user when none exists. Its nda-review skill lists this item as the backup and archival carveout check.